`engineering-workflow` is the sample plugin that acts as the full-featured template in `example-plugins.md`, a reference file of the create-cowork-plugin skill in Anthropic's knowledge-work-plugins repository. It uses skills, agents, hooks and MCP integration with tool-agnostic connectors. Its three skills are `team-processes`, `standup-prep` and `create-ticket`. Beyond the manifest and `README.md`, it contains these files:

```
skills/team-processes/SKILL.md
skills/team-processes/references/workflow-guide.md
skills/standup-prep/SKILL.md
skills/create-ticket/SKILL.md
agents/ticket-analyzer.md
hooks/hooks.json
.mcp.json
CONNECTORS.md
```